**My Claude data export came as several ZIP files. Can I extract them all into one folder?**

Give each ZIP file its own folder instead. When a Claude data export is large, the artifact list (the list of your artifacts with a link to each one) may be split across several ZIP files. If you unzip them into the same place, the parts may overwrite each other, and you'd end up with an incomplete list. With three ZIP files, for example, create three folders and unzip one file into each.